**Comparison: Claude Cowork and Claude Code**

Claude Cowork and Claude Code are two of the three ways to work with Claude in the Claude desktop app, and Chat is the third. All three run on the same Claude, so the choice is a choice of workspace.

| | Claude Cowork | Claude Code |
|---|---|---|
| Role | Product surface for agentic knowledge work | Agentic harness for developers and a full development environment |
| Typical task | Research, analysis, a finished document | Writing, testing or shipping software |
| What it works with | Local files and folders, connected cloud apps such as Slack and Google Drive, the browser via Claude in Chrome | Direct codebase access, local or remote environments |
| Tools | Connectors, skills, scheduled runs | Plan and code modes, visual diffs, git integration |

Anthropic's guide to deploying Claude across an organization treats the two as separate homes. Claude Code is where developers already live, it says, and Cowork does not try to replace it.

Tailoring Cowork to a department does not depend on engineers either. Cowork starts as a generalist and becomes a specialist for a given function through plugins, each of which bundles skills (encoded workflows), subagents (autonomous workflows) and connectors (two-way integrations with other systems). A plugin is a set of markdown files, which makes it portable and version-controllable. Anyone able to write a how-to doc can edit one, and no engineering team is needed to build it. Anthropic's Legal plugin shows the scale of effort involved: a product lawyer built it in one afternoon, pointing Claude at memos, risk frameworks and policy documents that the team already had.